**`CLAUDE_CODE_DISABLE_OFFICIAL_MARKETPLACE_AUTOINSTALL`**

`CLAUDE_CODE_DISABLE_OFFICIAL_MARKETPLACE_AUTOINSTALL`, set to `"1"` in the `env` block of managed settings, stops Claude Code's first registration of the official plugin marketplace, `claude-plugins-official`. A marketplace list in managed settings does the same job: either a `strictKnownMarketplaces` allowlist that leaves the marketplace out, or a `blockedMarketplaces` entry that names it. Setting `CLAUDE_CODE_DISABLE_NONESSENTIAL_TRAFFIC=1` doesn't stop this registration.

```json
{
  "env": {
    "CLAUDE_CODE_DISABLE_OFFICIAL_MARKETPLACE_AUTOINSTALL": "1"
  }
}
```